Recurring mistakes and user preferences show up across an agent's past runs, and an agent can improve over time if those patterns reach its memory. Because Claude Managed Agents keeps durable, persistent session logs, a scheduled process can read them between sessions, look over the memory stores, pull out patterns, and curate the memories. Anthropic calls that process Dreaming. It is included alongside Memory, another Managed Agents feature that draws on the same session durability.